A logistics dashboard analyzes a day's delivery records with an agent. The developer has already uploaded the CSV and holds the returned `file` object, and he wants it available at a known path from the moment work begins.

Claude Managed Agents, a beta API, handles this with session resources, which are items such as files that are mounted into a session. In the Ruby SDK he lists the upload in the `resources` array of `client.beta.sessions.create`, next to the IDs of an existing agent and environment:

```ruby
session = client.beta.sessions.create(
  agent: agent.id,
  environment_id: environment.id,
  async_tools: {type: "enabled"},
  resources: [
    {type: "file", file_id: file.id, mount_path: "/data.csv"}
  ]
)
```

The entry has three keys. `type: "file"` names the kind of resource, `file_id` points to the uploaded file, and `mount_path` sets where it appears, here `/data.csv`. Anthropic's Ruby examples also pass `async_tools: {type: "enabled"}` when creating the session.